**Can my Claude Code mod react to controls that belong to somebody else's mod?**

It can, through a matcher (the filter passed as the second argument to `on`) that has a `plugin` field. This works for another mod's controls, its panes, and its row above the prompt. Give the mod's name without its marketplace, or use `'*'` to cover every mod. In this JavaScript, `hook` is your handler function:

```javascript
// One specific mod
on('ui.press', { plugin: 'other-mod' }, hook)
// Every mod
on('ui.press', { plugin: '*' }, hook)
```

`{ plugin: '*' }` requires Claude Code v2.1.323 or later. On earlier versions, a hook with that matcher didn't run.